**The `VOYAGE_API_KEY` environment variable**

`VOYAGE_API_KEY` holds the model API key for Voyage AI, the third-party embeddings provider covered in Claude Platform's embeddings guide. Setting it is a convenience:

```bash
export VOYAGE_API_KEY="<your model API key>"
```

In Python, a client from the `voyageai` package picks the variable up automatically when it is created with no arguments. The variable is optional, since the key can be supplied directly through the `api_key` argument:

```python
import voyageai

vo = voyageai.Client()  # reads VOYAGE_API_KEY
vo = voyageai.Client(api_key="<your model API key>")  # explicit alternative
```

A key from MongoDB Atlas needs `voyageai` 0.3.7 or later.